Tracking who has joined or left a custom Zoom video session on Android, and what state each participant is in, is done through events from Zoom's Video SDK. The same kind of app may also handle several other paths: camera, microphone, share, chat, command and, optionally, raw data. Both sets of tasks are listed among the stated purposes of the Android Video SDK skill in the Zoom plugin, a partner-built Claude plugin for planning, building and debugging Zoom integrations.